**Porting a progress-update agent between platforms**

An agent that shows Claude's progress updates and reminds it when it goes silent can run in beta on the Claude API, Microsoft Foundry, Claude Platform on AWS, Amazon Bedrock, and Claude Models on Google Cloud (Anthropic managed or Google managed). One destination comes with its own instruction for passing the beta `thinking-display-updates-2026-08-18`. Requests sent through Amazon Bedrock's bedrock-runtime, where the feature is also beta, place that name inside the request body, in an array called `anthropic_beta`.